**How Channel instructions rank in Claude Tag**

Channel instructions, the standing guidance written on a Slack channel's Configure page, outrank channel memory, which is what people tell Claude in the channel and ask it to remember. Their relationship to admin guidance is different: Channel instructions sit alongside any instructions an admin has set for the workspace or the organization.